**Q: Longtime vim user here. Does Claude Code have modal editing for writing prompts?**

Yes, Claude Code has a vim editor mode for the prompt input. To turn it on interactively, run `/config` and go to the Editor mode option.

You can also set it in your user settings file, `~/.claude/settings.json`:

```json
{
  "editorMode": "vim"
}
```

With vim mode active you get NORMAL, INSERT and VISUAL modes. `Esc` takes you to NORMAL, keys such as `i` and `a` start inserting, and `v` or `V` begins a selection. Familiar motions like `h`/`j`/`k`/`l`, `w`, `b` and `gg` move the cursor in NORMAL mode. Watch out for `/`, which in NORMAL mode opens reverse history search and not the command menu.